**I put `~/**/.env` in Claude Code's sandbox deny list to hide env files. One of my projects has a folder called `.env`. Are the files in it still readable?**

They aren't. `sandbox.filesystem.denyRead` lists the paths that sandboxed commands in Claude Code can't read, and when a wildcard entry there matches a directory, the block extends to whatever that directory contains.

```json
{
  "sandbox": {
    "filesystem": {
      "denyRead": ["~/**/.env"]
    }
  }
}
```

So this pattern catches your `.env` folder and its contents along with ordinary `.env` files. Listing a parent directory in `sandbox.filesystem.allowRead` won't undo it, because a wildcard deny stays in force inside a broader allowed directory.